An engineer on an aquarium-maintenance advisor disabled the key the company had attached to its Claude Platform workspace, and left the storage bucket's own key running. A teammate asks whether the healthy bucket key means Anthropic can still open what it wrote there.

For Sealed Safety Data, it can't. When a workspace uses customer-owned storage and a customer-managed key (CMEK), this type of data is wrapped twice. Anthropic encrypts the content under the customer-managed key before writing it to the bucket. The storage service then encrypts the stored object again under the bucket's key. Once the customer-managed key stops working, Anthropic can't decrypt that stored content, whatever happens to the bucket's key. After a key is disabled, that point arrives within about an hour.

The double wrapping is specific to Sealed Safety Data. Transcripts and Safety Cases in the bucket are encrypted by the bucket's key alone.